**Where a `tnl_...` ID goes**

An ID of the form `tnl_...` identifies an MCP tunnel in the Claude API. To fetch that tunnel, the ID is placed as a string at the end of the URL, after `/v1/tunnels/`. That position is the `tunnel_id` path parameter of Get Tunnel, an endpoint of the Tunnels API (research preview, subject to change with no deprecation period, beta header required). Below, `$TUNNEL_ID` supplies the value.

```bash
curl https://api.anthropic.com/v1/tunnels/$TUNNEL_ID \
    -H 'anthropic-version: 2026-10-21' \
    -H 'anthropic-beta: mcp-tunnels-2026-06-22' \
    -H "Authorization: Bearer $ANTHROPIC_API_KEY"
```